On the results page for a crossword-clue writer using the Claude API, one reserved case has scored poorly in every round. The developer assumes that since the number is allowed on the page, it is fair to aim the next prompt edit at it.

Claude Platform's eval hillclimb, which improves an app through scored rounds of changes, has a rule for pages beyond `report.html`: keep the held-out set held out. The held-out set is the test split, the cases reserved for measuring. The rule works in two ways. First, it limits what the page may show, so test-split transcripts, artifacts and judge explanations appear only as links. Second, nothing the page does show about a test case feeds the next change. The low crossword score can be displayed, but it cannot shape the next edit.